# Code review: a launch script for Code Mode

This shell script is meant to start Claude Code with Code Mode, the experimental, off-by-default feature in which Claude writes JavaScript that makes tool calls.

```bash
export CLAUDE_CODE_EXPERIMENTAL_CODE_MODE=1
export ANTHROPIC_AUTH_TOKEN="$TEAM_TOKEN"
claude --restricted --remote-control --model sonnet --disallowedTools REPL
```

**`ANTHROPIC_AUTH_TOKEN`.** Drop it. The fix for `it doesn't work with an API key helper` is to remove `apiKeyHelper`, this variable, and any `Authorization` or `X-Api-Key` header in `ANTHROPIC_CUSTOM_HEADERS`. Afterward, sign in or set `ANTHROPIC_API_KEY`.

**`--restricted` and `--disallowedTools REPL`.** `REPL` is the tool that runs Code Mode's code. For the reason `this launch's tool options`, start without `--restricted`, take `REPL` out of `--disallowedTools` and your `deny` rules, and add `REPL` to `--tools` if you pass that flag.

**`--remote-control`.** The reason `it doesn't work in background jobs` is resolved by starting in the foreground without this flag. When that reason shows in a teammate's split pane, the in-process display mode runs teammates in Code Mode.

**`--model sonnet`.** Aliases like this one select older models on some providers, which can lead to `it only works with Opus 5.5, Sonnet 5.5 and later models`. Pass the full name of a supported model that the account can use. On Microsoft Foundry, pass the name of your deployment of such a model.

Suggested revision, for a user who has signed in or set `ANTHROPIC_API_KEY`:

```bash
export CLAUDE_CODE_EXPERIMENTAL_CODE_MODE=1
unset ANTHROPIC_AUTH_TOKEN
claude --model claude-opus-5-5
```

Settings files need the same review for `apiKeyHelper` and for a `deny` rule on `REPL`.